A marketing lead asks Claude to help build a package that keeps her company's documents on brand, and she wonders what gets built first and whether she needs to hand anything over.

Anthropic's skill-creator skill, in the financial-services repository, says implementation of a skill begins with the reusable resources identified during planning: the `scripts/`, `references/`, and `assets/` files. Scripts are executable code, references are documentation loaded into context as needed, and assets are files used in output. The guide notes that this step may require user input, and its example is close to her case. When implementing a `brand-guidelines` skill, the user may need to provide brand assets or templates to store in `assets/`, or documentation to store in `references/`. She should be ready to supply her templates and her written brand rules.